March 31, 2027 is the last day on which an organization with HIPAA compliance enabled can bring work from the standalone Claude Science app into Claude. Other users aren't bound by that date, and losing app access doesn't stop them from moving projects later. A Team or Enterprise member who can't do it may be waiting on an admin's permission, or the organization may not have the option yet. The place to add the work is claude.ai/move-claude-science.